Reading analytics for a GrowSurf campaign through Claude involves two separately named tools, `growsurf_get_campaign_analytics` and `growsurf_get_campaign_activation_analytics`. Three more tools read other campaign data: `growsurf_get_campaign` for the campaign, `growsurf_get_campaign_design` for its design and `growsurf_get_campaign_emails` for its emails. This set of five is part of the GrowSurf plugin for referral and affiliate programs, listed in the Claude marketplace.